"What do I need on hand before touching a branch's record?" asks an engineer writing a runbook for a library-catalog assistant. The product serves dozens of public library branches through the Claude API, and on-call staff sometimes have to inspect, edit or remove one.

Each branch has a Claude Platform user profile, the record created for an end customer. Checking it for a restriction or ban, updating it and deleting it all have the same two prerequisites.

The first is the user profile's ID, which starts with `uprof_` and which the app stored when it created the profile. It fills the `{id}` in calls such as `GET /v1/user_profiles/{id}` and `POST /v1/user_profiles/{id}`.

The second is credentials for the organization that created the user profile. The runbook should name the same credentials the profile was created with.